**Creating a workspace on Claude Platform fails with `Workspace limit reached`. What's the cap?**

By default, an organization can have up to 1,000 workspaces. Once you are at that number, an attempt to create another one comes back as a `400` error whose message is `Workspace limit reached`.

Two kinds of workspace are left out of the count: archived workspaces and the organization's default workspace. An organization with 1,000 active workspaces of its own is therefore at the limit even though the default one isn't included, while archived ones take up none of the allowance. If you need more than 1,000, contact your account team.